It is October of Rosa's first year and she has never written a course outline. Setting up Anthropic's law-student plugin, she shares syllabi and class notes but has nothing to offer in the outlines category.

The `/law-student:cold-start-interview` skill, which runs the plugin's setup, covers this case. If a student shared no outlines, it tells Claude to make an offer at the end of the materials section: "Want me to write a starter outline skeleton for your most-avoided subject, in the format you described? You can edit it as you go and it seeds the outline builder for future runs."

Both inputs come from earlier answers. Rosa named Civil Procedure as the subject she keeps not studying, and she described how she would outline. If she accepts, she gets an editable skeleton that seeds later runs of `/law-student:outline-builder`.